# How to trace an `injection failed` error in Claude Tag to your own logs

Use these steps when Claude, working through Claude Tag's federated agent access, reports HTTP 502 with a reason starting `injection failed ("<connection name>")`. The name can be absent, for example in a channel where Claude has channel-only access.

1. **Read the rest of the reason.** It may stop after the name, or add that the sign-in was refused, that no identity token was issued, or that the connection isn't available in this channel. For the last two, follow what the reason says or check where the connection applies.
2. **Compare channels.** For other reasons, if the connection works elsewhere, first confirm that your rule allows this channel's agent.
3. **Open the log for the connection type.**
   - *AWS role:* CloudTrail, the role's `AssumeRoleWithWebIdentity` event, in US East (N. Virginia) or a multi-region trail.
   - *Google Cloud identity:* Cloud Audit Logs. Read the Security Token Service API entry for the token exchange, the IAM Service Account Credentials API entry if you named a service account, and the Policy Denied audit log if you use VPC Service Controls.
   - *Authorization server:* your server's log for the `POST` to the token endpoint.
4. **Wait before treating an empty log as proof.** Logs arrive with a delivery delay.
5. **Interpret a log that stays empty.** On AWS, unless the reason says the sign-in was refused, Claude may have reused credentials from an earlier sign-in. On Google Cloud, the exchange may have been refused without being logged. Outside those two cases, no attempt in the logs plus a reason that doesn't mention a refused sign-in means the token wasn't issued, and you should contact Anthropic.
6. **Fix the configuration** that the logged refusal names.